Kenji has a draft spec for a gift-card feature at an online bookstore, and the bottom of the page is a pile of unanswered doubts. Nobody knows who owns them or whether work can begin while they sit there.

For product requirements documents, the write-spec skill in Anthropic's product-management plugin gives the Open Questions section two rules. Claude tags each question with who should answer it: engineering, design, legal, data or stakeholder. Claude also distinguishes blocking questions, which must be answered before starting, from non-blocking ones, which can be resolved during implementation.

In Kenji's spec, whether the existing checkout system can hold a stored balance might be tagged engineering and marked blocking. The wording of the confirmation screen might be tagged design and marked non-blocking, so the team can settle it while building.